At a bike repair shop, the owner's booking tool shows open time slots inside the chat. A customer asks for Tuesday, then for Friday, then scrolls up and taps a Tuesday slot in the older panel. The conversation receives a choice from a view that had already been replaced.

This happens because earlier MCP app widget instances stay mounted. Each call to the tool mounts a fresh iframe, and a click on a stale one can still call `sendMessage`, which injects a visible message into the conversation, after a newer widget has rendered. The `build-mcp-app` skill in the mcp-server-dev plugin (anthropics/claude-plugins-official) calls this supersession and recommends detecting it with a `BroadcastChannel`, then making older instances inert:

```js
let superseded = false;
const seq = Date.now() + Math.random();
const bc = new BroadcastChannel("my-widget");
bc.onmessage = (e) => {
  if (e.data?.seq > seq) {
    superseded = true;
    document.body.classList.add("superseded");
  }
};
bc.postMessage({ seq });
```